`archive` performs a soft delete on a Workload Identity Federation (WIF) service account, federation issuer or federation rule in the Claude Admin API. It is idempotent: a second call on a resource that is already archived succeeds. A dependency can block it, however. While a live federation rule references an issuer or a service account, archiving that issuer or account returns `400`, so the rule goes first, as in this Python SDK sequence:

```python
client = anthropic.Anthropic()

client.organization.federation.rules.archive("fdrl_01ABCDEFabcdef0123456789XY")
client.organization.federation.issuers.archive("fdis_01ABCDEFabcdef0123456789XY")
```